Developers who set up customer-owned storage on Google Cloud Storage (Enterprise Frontier Safeguards, beta) with an Anthropic SDK or the `ant` CLI don't write the authentication or `anthropic-version` headers themselves, since the client supplies both. The beta header depends on the kind of Admin API call. Workspace calls setting `inference_data_privacy` need it passed by hand, while the client includes `anthropic-beta: efs-2026-10-01` without being asked on External Storage requests, those concerning Anthropic's record of the bucket.